**A caller passes two parameters that contradict each other. Warn or raise? And how detailed should the message be? (anthropic-sdk-python)**

Raise. The CLAUDE.md contributor guide for Anthropic's Python SDK says conflicting parameters raise instead of warning, because a warning is easy to miss. Code should warn only when it is not also raising. For arguments that can't be combined, the guide names the builtin `ValueError`.

On wording, the rule is one message per failed check. Each message includes the actual value or type, so that the person reading it can tell which check failed.